# Glossary: five terms for Managed Agents webhooks

These terms come up when a server receives notifications from Claude Managed Agents.

**Managed Agents webhook.** A POST that Anthropic sends to your HTTPS endpoint when a Managed Agents resource changes state. It is an alternative to holding an SSE (server-sent events) stream open or polling for changes, and it suits an application that wants Anthropic to push updates to its own server.

**Thin payload.** The body of that POST. It holds the event type and resource IDs only. A handler that needs the current state of the resource fetches it after the delivery arrives.

**Direction.** Managed Agents webhooks travel from Anthropic to you and describe session and vault state. A webhook from a third party that triggers a session, such as a GitHub push handler that calls `sessions.create()`, falls outside the feature. That handler is ordinary application code, and Anthropic defines no wire format for it.

**Signing secret.** The 32-byte value, prefixed `whsec_`, that belongs to an endpoint. It is shown once, when the endpoint is created, so it must be stored at that moment. The SDK method `client.beta.webhooks.unwrap()` reads it from the `ANTHROPIC_WEBHOOK_SIGNING_KEY` environment variable. Every delivery is HMAC-signed and arrives with three headers: `webhook-id`, `webhook-timestamp` and `webhook-signature`. A single `X-Webhook-Signature` header is not the format, so a check written against it does not match.

**Event ID.** The value of `event.id` on the parsed event. It names the event, not the delivery, so a retry repeats it. In the Python SDK with Flask, a handler uses it to skip work that it has already done, where `seen_event_ids` is the application's own record of handled events:

```python
if event.id in seen_event_ids:
    return "", 204
seen_event_ids.add(event.id)
```